**Interview question: "You fixed an edit and the numbers are flat. What now?"**

*Setup given to the candidate:* A harness calls the Claude API with Sonnet 5.5, which has preserved thinking, so rewriting already-sent history invalidates later `thinking` blocks. The diagnosis kind on the failing request was `multiple`. The candidate fixed the cause named in the diagnosis header, re-ran the replay probe (which replays a slice of conversations and counts dropped blocks), and saw identical breaks.

*A strong answer covers the following.*

The header never listed everything. It reports the cause of the first failing block only, and `multiple` signals further edits; `prefix_diff.py`, run on the pair of requests where the conversation first breaks, prints one attribution line for each.

The probe was therefore run too early. While any edit survives on that pair, the drop count cannot change, so flat numbers prove nothing about this fix. An individual fix is assessed by the pair diff, and it is right if its line has vanished. The probe's turn comes when all lines are cleared.

The candidate should then name the possible verdicts:

- The line reads MATCH: keep the diff.
- The pair diff is unchanged: either the diagnosis was mistaken or the slice never ran that code path. In the second case the slice is extended and the claim is not.
- The line cleared but the quality eval moved: record the result and revert, unless the change was made for safety.

*A weak answer* reverts on the probe result alone and discards a fix that may be correct.